**Q: When a pulse day record says `data_complete: false`, I figure the trend chart should leave a hole there instead of dropping to zero. Is that the intended behavior?**

It is. The pulse day record contract in the claude-for-manufacturing plugin says that a day with `data_complete: false` is a gap in the trend and never a zero. The flag is false when the planning, production output and downtime exports do not each cover the whole production day.

The reason given is that a reader plotting such a day as a low day has turned "we could not see it" into "it was bad." The plugin has a file, `absent-is-not-zero.md`, that exists to stop that failure.